**`anthropic_federation_rule`**

`anthropic_federation_rule` is a resource in the Anthropic Terraform provider, which is in public beta. It defines an authorization rule that binds an external OIDC (OpenID Connect) identity to Anthropic. The rule evaluates its match conditions and then mints an OAuth access token for the resolved target, the identity that the token acts as. Each token is scoped to a single workspace where the rule is enabled. When a rule is enabled for more than one workspace, the caller chooses the workspace at exchange time.